**Q: I updated a tool description on my agent in Claude Managed Agents, and that tool stopped asking for approval. I never touched the permissions. What happened?**

Updates replace `tools`. If your update sent the custom tool without its `permission_policy`, the policy was silently reset to the default, `always_allow`. Include the policy again every time you send `tools` in an update:

```json
{
  "tools": [
    {
      "type": "custom",
      "name": "get_weather",
      "description": "Fetch current weather for a city.",
      "input_schema": {
        "type": "object",
        "properties": {
          "city": { "type": "string", "description": "City name" }
        },
        "required": ["city"]
      },
      "permission_policy": { "type": "always_ask" }
    }
  ]
}
```

To repair your agent, send another update whose `tools` carries the intended policy on each custom tool.